**Q: Am I right that Shahboz Ibragimov still reviews and sends the customer emails himself, even with his Nakama agents running?**

Yes. Ibragimov, a business development representative on Anthropic's Japan team, wrote on October 16, 2026 that his role is to review anything that requires human judgment. A written rulebook defines each agent's lane, and items such as pricing questions, sensitive accounts and ambiguous asks route to him. Three agents draft email: Henji (replies to customer emails), Sabaki (first-touch emails to leads) and Nokori (meeting follow-ups). Every draft from them arrives with a short summary at the top of what's going on. He reads the summary, confirms, makes revisions and sends, without tracing the whole thread for context.